# Claude as a research assistant for literature reviews

A thorough literature review means reading hundreds of papers to find the dozen that matter. Much of that effort is mechanical sorting, and Claude can take it on when it is connected to a research database.

The workflow begins with a research question. Once the researcher states it, Claude works in three stages:

1. **Discovery.** Claude searches a connected database, such as PubMed, for papers relevant to the question.
2. **Prioritization.** Claude helps the researcher decide which of those papers are the most important to read.
3. **Organization.** As the researcher uploads each paper and works through it, Claude organizes the findings.

The time savings come from three things: Claude searches databases systematically, it judges each paper's relevance against the researcher's own specific questions, and it keeps the findings in order. The researcher is then free to concentrate on synthesis and original analysis.

Discovery depends on a connector, which is a link between Claude and an outside tool or database. In the literature review workflow taught by Claude Academy, the PubMed connection is the required context. With PubMed connected, Claude can search the full PubMed database and is no longer confined to papers the researcher already has on hand.

PubMed is not the only possible database. A researcher whose field is covered by other databases can check the directory for more connectors that let Claude search beyond PubMed.